Before a procurement-software vendor invites customers to apply to Anthropic for zero data retention (ZDR), its platform engineer wants to know what the company itself must have in place. She has API keys and working code, but she isn't sure about agreements or who signs what.

Two of Claude Platform's prerequisites for this path concern exactly that. First, the vendor's organization that serves end customers (the vendor's own customers) needs a Legacy ZDR arrangement, because that arrangement is what provides ZDR. If the organization has none, the vendor asks its account team. Second, the vendor needs an admin who can accept the terms in the Verification Portal, where the Platform Zero Data Retention terms are accepted. The engineer should find out who that person is and how to open the portal before she begins.